Omar committed extra writable folders to his repository's `.claude/settings.json`. They work on his personal laptop but have no effect on his company-managed one.

Normally Claude Code merges `sandbox.filesystem.allowWrite` entries, the extra paths sandboxed commands may write to, across the settings files a session loads, and adds paths from `Edit(...)` allow rules that apply to the sandbox. A stricter setting, however, can make it ignore a repository's entries. One example is `permissions.blockReadsOutsideWorkingDirectories` when it covers sandboxed commands; in that case the repository's `Edit(...)` rule paths are ignored too. Another is certain keys, or a read deny such as a `denyRead` entry, in managed settings (those the organization deploys) or passed with `--settings`. Omar should check whether either applies on the company laptop.